**Q: Before I add the Magic Patterns plugin to Claude, I want to know what it exposes. I recall a short list of tools, three or so, with one of them for changing a design. Is that correct?**

That is correct. The Magic Patterns plugin's listing in the Claude marketplace names exactly three tools, which are the operations the plugin makes available to Claude:

- `get_design`
- `read_files`
- `update_design`

The one you are remembering is `update_design`. The listing gives only the tool names, with no parameters or descriptions for them. It presents the plugin as a way to discuss and iterate on Magic Patterns designs directly from Claude, and it describes Magic Patterns as an AI agent specialized in frontend design.